**Code review: our poller saves its start time and reuses it next run. Anything wrong?**

Yes, it can lose sessions for good. In the Claude Enterprise Compliance API, a new call in a local session (one on a user's machine) becomes queryable only after a short processing delay. If a session's final call was still indexing at your saved time, the bound moves past it and no later run returns the session, with no error.

Set `updated_at.gte` a few minutes before the previous run's start. For a run that began at 06:30:

```bash
curl --fail-with-body -sS -G \
  "https://api.anthropic.com/v1/compliance/apps/sessions/local" \
  -H "x-api-key: $ANTHROPIC_COMPLIANCE_ACCESS_KEY" \
  -H "anthropic-version: 2026-10-21" \
  --data-urlencode "updated_at.gte=2026-08-03T06:25:00Z"
```

Then deduplicate sessions on `id`, re-fetch their transcripts, and deduplicate messages on `id`.